**An MCP publish job can look protected and not be**

A workflow that publishes to the preview MCP Registry may name an environment and still leave its token open. GitHub silently auto-creates a nonexistent environment without rules the first time it runs, and repository and organization secrets flow into the job regardless. Real protection needs the token stored on the environment plus configured rules such as branch restrictions or required reviewers. The line below only lets the job read such a secret; it is the `environment:` key.

```yaml
jobs:
  publish:
    environment: mcp-registry-publish
```